**Q: What exactly should the server entry look like if I pin npm packages with a lockfile for the Claude plugin directory? On Windows I usually wrap things in `cmd /c`.**

Leave the wrapper off. For an organization with Verified status, which can run npm packages in a plugin, the lockfile form sets the MCP server's `command` to `npx` and begins `args` with `-y` and the exact package version:

```json
{
  "mcpServers": {
    "my-server": {
      "command": "npx",
      "args": ["-y", "<package>@1.2.3"]
    }
  }
}
```

No shell such as `cmd /c` is allowed, and neither is any other `npx` option. The package you start must be the server's own, not a script runner such as `tsx` or `zx`. This npm lockfile form doesn't cover an LSP server.